A pending invite for an admin, addressed to `user@example.com`, is the sample organization invite shown for `GET /v1/organizations/invites/{invite_id}` in the Claude API reference. The word `"pending"` is the value of `status`, `"admin"` is the value of `role`, and the address sits in `email`. An array of strings accompanies them under `rbac_group_ids`. These are example values from the response of the beta Get Invite endpoint.